**Standard Contractual Clauses in Anthropic's DPA**

Standard Contractual Clauses (SCCs) come with Anthropic's Data Processing Addendum (DPA). The DPA, together with its SCCs, is automatically incorporated into Anthropic's Commercial Terms of Service, the terms for commercial products such as Claude for Work and the Claude API. When Claude is reached through a third-party platform or service provider, that platform's terms of service govern the use instead.